**`Mcp-ParamEncoded-{Name}`: a rejected header name**

`Mcp-ParamEncoded-{Name}` was an example header name that SEP-2243 considered and rejected. SEP-2243 is the Model Context Protocol (MCP) proposal, created 2026-02-04 and now Final, that mirrors request fields into HTTP headers on the Streamable HTTP transport. The idea was to signal encoding through the header name instead of the value format, which removes in-band ambiguity. It lost for three reasons: it doubles the header namespace, every intermediary must check two header names per parameter, and a conflict rule is needed when both headers are present. Encoded values go in `Mcp-Param-{Name}` as `=?base64?{value}?=` instead.